A platform engineer notices in his logs that his agent delegated work to a helper he never wrote. He wants only his team's own named helpers to be used when delegation happens.

What he saw is the built-in `general-purpose` subagent of the Claude Agent SDK. Claude gets it whenever it calls the Agent tool without a `subagent_type`, the value that names which subagent to run, and this works even in an application that defines no agents of its own. To remove that default, he sets an environment variable:

```bash
export CLAUDE_AGENT_SDK_DISABLE_BUILTIN_AGENTS=1
```

With that setting in place, an Agent tool call that omits the type no longer falls back to `general-purpose`. It fails with the error `subagent_type is required`.